A game developer keeps scratch notes and benchmark output in the working copy that her Code session in Claude Desktop uses, without ever committing them. Her pull request merges, the session is archived automatically, and the notes are gone. Her studio uses a third-party (3P) deployment.

This follows a change in Claude Desktop v19.9903.0 (2026-12-10). For 3P deployments, archiving in Code changed so that, after a session's pull request merges, archiving by Auto-archive or by Claude deletes the untracked files in the session's worktree in more cases. The worktree is the session's working copy, and untracked files are those that Git isn't tracking.

There are two ways to keep such files: commit them, or move them out of the worktree. From now on she moves her notes to another folder before the pull request merges.